**`platform_memory_store_deleted`**

This activity type in Anthropic's Compliance API feed records that an agent memory store was deleted. It carries one caveat about timing: for very large stores, removal of the memory content may complete asynchronously. The feed is listed with `GET /v1/compliance/activities`, and passing the name in the `activity_types[]` query parameter narrows the results to store deletions.

```
GET /v1/compliance/activities?activity_types[]=platform_memory_store_deleted
```